**Application code owns the second attempt**

A developer might assume that the Claude SDK repeats a structured outputs request whose output missed the JSON schema. It doesn't. Any further attempt has to come from the application, which discards the mismatched response and sends the request once more. The case in question is a Claude API response, from a model later than Claude 5.5, that ends with the stop reason `schema_enforcement_failed`.